Ship it, fix it or stop it: builders working with AI have to make this call about their products, and feedback loops and tests serve as their safety net when they do. The responsibility begins with asking whether the thing should exist and continues after launch, when the question becomes whether users are being served. In the Claude Academy course AI Fluency for Builders, this full ownership is taught as Diligence, one of the four competencies in the 4D Framework.